Four POST requests to `https://api.anthropic.com/v1/messages` showed up in the log for each sample question in the Claude Cookbook's LlamaIndex multi-document agents notebook (Python, March 2, 2024, using `claude-opus-5-5`). Those runs, covering Toronto, Houston, Boston and Chicago, each used a single tool call by the selected city's `ReActAgent`. One question therefore did not map to one Claude API request. All four requests in a run came from one line of code, a call to `query_engine.query()` on the top-level engine.

```python
response = query_engine.query("Summarize about the sports teams in Boston")
```